**Code review: stale assumptions after upgrading the Anthropic Python SDK to 2.25.0**

The pull request moves a service from a release older than 2.21.0 to version 2.25.0 (2026-12-22). Four places need changes before merge.

**1. Plugin scan comparison.**

```python
if content_scan.reason == "credential-exposure":
    flag_plugin()  # our own helper
```

This branch will stop running, and nothing will raise an error. Version 2.21.0 (2026-12-14) made the plugin field `content_scan.reason` an enum and respelled its values from kebab-case to snake_case. Compare against `credential_exposure`, and look for other hyphenated reasons in the codebase.

**2. Telemetry health.**

```python
error = delivery_health.last_error
```

Version 2.22.0 (2026-12-16) removed the deprecated fields from the beta telemetry destinations resource. `last_error`, `last_error_at` and `last_success_at` belong under `delivery_health.traces`:

```python
error = delivery_health.traces.last_error
```

The cleanup routine has a related bug: the API's response to deleting a destination carries `telemetry_destination_id` instead of `id`. That release also added telemetry destinations outside beta, gave the beta resource the same fields as the generally available API, and stopped it from sending a beta value by default.

**3. MCP tool results.** The loop over `mcp_tool_result` content treats every item as text. Version 2.23.0 (2026-12-18) added images in MCP tool results, and in the beta types each item became a text block or an image block. Check each item's type first. To use the feature, send `mcp-client-2026-11-21` in place of the earlier MCP beta header.

**4. Refusal handling.** The handler reads refusal fields from `stop_details` unconditionally. In the beta types of 2.25.0, `stop_details` became a union, and `schema_enforcement_failed` joined its types. Test which type arrived, and read the refusal's fields only when it is a refusal.